**Q: My reading of the On-Call Kit is that Claude can't open an incident on its own, even when it spots something bad. Is that right?**

Yes. The ONCALL.md policy template in Anthropic's On-Call Kit says "An incident exists when a human declares one." Claude may propose that something deserves an incident, but it never declares one itself. Your team writes the declaration method into a placeholder. The template's examples are "start a thread here beginning 🔴 INC:" and "tag the pager incident ci-infra". Whichever method you choose must match the `incidents` binding in `STACK.md`, the generated file that maps each capability the kit's skills refer to onto the tool your channel actually has connected.